**Q: A teammate pasted `claude-fable-5-2` into our code, and I've never seen that name. Is it a typo, or does the Anthropic Python SDK actually know it?**

It is a real model name. Version 2.7.0 of the Anthropic Python SDK (anthropic-sdk-python), released on 2026-11-09, added two models: `claude-fable-5-2` and `claude-mythos-5-2`. Both identifiers are lowercase, with hyphens between the parts and the version written as `5-2`. If your installed SDK is older than 2.7.0, it predates the release that added them, so check your pinned version and move to 2.7.0 or later to get an SDK that includes both names.